**For a conversation of around 40 requests, how many times more would I pay if nothing were cached?**

About seven times more on Anthropic's 20-issue triage job, using the 5-minute prompt cache with no pauses between turns. On Claude Sonnet 5.5, each session was one 40-request conversation and averaged $0.51 USD cached against $3.70 USD uncached, a factor of 7.3. On Claude Opus 5.5 at its default `medium` effort, sessions averaged $1.02 USD against $6.93 USD, a factor of 6.8.

The uncached numbers were calculated, not run. Anthropic took the recorded token counts from three sessions per model, charged every input token at the regular input price, and left output tokens unchanged.